A crossword-hint app on Claude Sonnet 5.5 shortens long histories before each call, yet its latest replay of recorded sessions reported no lost reasoning. The developer wonders what to look at before believing that.

She should look at the test data first, and only then at her code. Preserved thinking on Claude Sonnet 5.5 ties every `thinking` block to the conversation that produced it, so an edit to an earlier turn invalidates the blocks after it. The Claude API can only catch that edit in a request that sends such a block back.

The number to check is therefore the count of replayed thinking blocks in the slice of conversations under test. It comes first on every run, including reruns after a fix. A clean result counts only when the slice replays thinking on most turns.